# Troubleshooting: a Claude plugin works in Claude Code but not on claude.ai or in Cowork

A plugin is a folder of skills, MCP connectors, commands, and agents with a manifest at `.claude-plugin/plugin.json`. The Claude apps support different sets of components, so a difference between surfaces is often not a bug.

**The zip upload is rejected with a message about `plugin.json`.**

```
plugin.json must be at .claude-plugin/plugin.json at the zip root (or inside a single top-level directory)
```

Look at the structure of the archive. The manifest may sit more than one folder deep, or extra files may have been zipped alongside the plugin folder. An upload to claude.ai accepts the folder as the archive's single top-level entry, and it also accepts the folder's contents placed directly at the zip root.

**The plugin won't install at all.** Check for a `bin/` directory at the plugin's top level. Claude Code supports executables in `bin/`, but that directory stops both claude.ai and Cowork from installing the plugin. It is the exception among Claude Code-only components: language servers, per-user configuration prompts, output styles, and dependencies between plugins are skipped by the other apps without blocking the install.

**A component shows up on one surface and not another.** Compare it with what each app loads before debugging:

* Skills and commands load everywhere.
* A local MCP server, started by the app as a command, loads in Claude Code and in Cowork sessions running on the person's computer. When chat doesn't start it, chat is working as designed.
* Agents and hooks load in Cowork and Claude Code. Chat ignores them without an error, except in a conversation with the unified Claude experience, which combines chat and Cowork.